After installing Anthropic's Claude Platform CLI from source, one thing to check is whether `$(go env GOPATH)/bin` is on your `PATH`, since Go puts the binary in that directory. This line adds it:

```bash
export PATH="$PATH:$(go env GOPATH)/bin"
```

The source install itself needs a Go version of 1.26.11 or newer, and the command that produces the `ant` binary is:

```bash
go install github.com/anthropics/anthropic-cli/v2/cmd/ant@latest
```